Windsor.ai for Local Business, a Claude marketplace plugin, includes six skills. They are `facebook-organic`, `google-business-profile`, `instagram`, `linkedin-pages`, `local-business-get-started` and `local-business-insights`. The first four are each tied to one platform, while `local-business-get-started` handles setup and `local-business-insights` reports on local businesses and multi-location brands through Windsor.ai.